A platform engineer has been asked to set up an automated way to tell whether the company's coding agent keeps doing acceptable work, and she is starting from an empty folder. Anthropic's AI-native SDLC playbook describes how to build continuous evals for this. She first collects 20 to 50 real tasks from recent work, each with its expected or accepted outcome. She then writes each task as an eval, meaning the prompt plus the checks that define acceptable: tests pass, lint clean, behavior unchanged, policy followed. Four things need to exist first. These are a CLAUDE.md (the repository's instruction file for Claude), the feedback loop that lets Claude verify its own work, CI that can run Claude Code non-interactively, and an API key with budget for eval runs.